An installation with bubblewrap older than 0.5.0 gets a warning stating which version was found, and it is not refused. The version comes from `bwrap --version`, executed a single time per `bwrap` path, with the outcome (including the absence of an answer) remembered until the process ends. In Anthropic Sandbox Runtime (srt), the function responsible is `checkDependencies()`.